# Reviewer's checklist: tables in an initiating-coverage report

Anthropic's `anthropics/financial-services` repository says its agents draft analyst work product for review by a qualified professional. This checklist covers table requirements in Step 2 of Task 5 (Report Assembly) of the initiating-coverage skill, in the equity-research plugin.

**Count and origin**
- The report has 12-20 properly formatted tables, made up of five named tables and 7-15 additional ones.
- Claude extracted them with its XLSX skill from `[Company]_Financial_Model_[Date].xlsx`.

**Table 5, Comparable Companies**
- The data comes from the `Comparable Companies` tab, which Task 3 added to the workbook.
- Rows list 5-10 peers plus the target company, followed by the statistical summary.
- Columns give Company, Ticker, Market Cap ($B), EV/Revenue for LTM and NTM, EV/EBITDA for LTM and NTM, P/E for NTM only, Revenue Growth and EBITDA Margin. EV means enterprise value, LTM last twelve months and NTM next twelve months.
- The bottom rows are Maximum, 75th Percentile, Median, 25th Percentile and Minimum. The skill treats verifying them as critical, and Claude is to report an ERROR if the summary is absent.

**Scenario Comparison table**
- It was read from Task 2's `Scenarios` tab.
- Bull, Base and Bear form the columns, and metrics such as Revenue, EBITDA and margins form the rows.

**Other supporting tables the skill lists**
- Cash flow statement
- Balance sheet highlights
- Key metrics dashboard
- Margin bridge
- Working capital schedule
- TAM (total addressable market) sizing table
- Market share table